**How many days do Claude Managed Agents session transcripts live before they expire? I figured there'd be an automatic cleanup.**

Don't plan around a countdown. Transcripts persist until you delete them. In Claude Managed Agents (beta), a session is a stateful resource, so its transcript stays stored, and removing it is an action you take yourself.

If you want old transcripts gone, make deletion part of your own workflow, for example as a step that runs once you have collected an agent's results. On the related question of zero data retention (ZDR): Managed Agents is not eligible, except for self-hosted Managed Agents under Legacy ZDR. Sessions are served by `/v1/sessions`, one of the endpoints this status applies to.